**`sharepoint_list_sharing_links`**

`sharepoint_list_sharing_links` is a read tool in the local Microsoft 365 connector for Claude Desktop. It lists the sharing links that a file has and reports three details about each one: what the link allows, who it works for, and when it expires. The tool has one stated limit, which is that it doesn't return a link's address, so Claude can describe the links but cannot get them from this tool.